When a Plugin has more versions than one response holds, the rest are fetched with a token from the previous response:

```bash
curl "https://api.anthropic.com/v1/organizations/plugins/$PLUGIN_ID/versions?page=page_MjAyNi0wOS0xNlQxNDowNTowOVo" \
    -H 'anthropic-version: 2026-10-21' \
    -H "Authorization: Bearer $ANTHROPIC_API_KEY"
```

The token travels in the `page` query parameter, which allows a length of up to 2048. List Plugin Versions returns it in the `next_page` field, a string or null. This Claude Plugins API endpoint is open only to Claude Enterprise organizations without HIPAA readiness enabled.